Some delete commands in Git Bash on Windows don't name what they remove, for example:

```bash
cd out && rm -rf *
```

Before Claude Desktop v20.3155.1 (2026-12-24), Claude refused such commands, and that refusal continues wherever a deny or ask rule covers files or Bash commands. Without such a rule, the release handed the decision in third-party (3P) deployments to the safety check of Auto mode in the Code tab.